An event planner has a conference deck full of high-resolution venue photos and two promo videos. She wants Claude for M365 to restyle most of it, and the file is already heavy.

Large pictures and media make a presentation bigger, so she should compress them in PowerPoint before asking Claude for large changes. For pictures, she uses Picture Format, Compress Pictures and clears "Apply only to this picture". For audio and video, she uses File, Info, Compress Media, which is in PowerPoint on Windows.

She saves a copy of the presentation first. Deleting cropped picture areas and discarding editing data cannot be undone, so the copy is her way back if she later needs the uncropped venue shots.